Placing a stop command in a Claude Managed Agents session's history starts with one question: was the session paused at its budget cap when the command was sent? If so, the event was never stored and cannot be found. Otherwise, look at the events on either side, note their IDs, and match the time. In the current implementation a `user.interrupt` may have an empty ID, which makes `processed_at` the field to rely on.